**Lifetime of a claude.ai sign-in to Claude for M365**

A claude.ai account sign-in to the Claude for M365 add-in expires 27 to 30 days after the user signed in, and the user then signs in again. Frequent use does not extend it. The same lifetime applies to a sign-in to an organization that manages the add-in from the Enterprise Admin Console. The sign-in can also end earlier, for example if it is revoked or if the user signs out in a task pane sharing the same storage.